An IT-minded litigation analyst notices that a produced document contains the text `=HYPERLINK(...)` and wonders what happens when it is quoted in a spreadsheet a lawyer opens. Excel or Sheets could execute such a string as a formula, a risk known as formula injection. The /claim-chart skill in Anthropic's claude-for-legal repository (litigation-legal plugin) tells Claude to check every cell written to CSV, XLSX or Sheets for a leading `=`, `+`, `-`, `@`, `\t` (tab) or `\r` (carriage return), and to prefix it with an apostrophe (`'`). The default is neutralize-then-write.

```
'=HYPERLINK(...)
```

The skill explains that verbatim evidence from adversarial sources can turn a chart into a data-exfiltration or RCE vector, and that RFC 4180 quoting alone does not defeat this. It also says to log the cells where the prefix was applied, so the reviewer sees which quotes were neutralized.